**After `storage_verification_failed`: the second attempt**

`storage_verification_failed` means that a check failed when you sent the Admin API's activate request for an External Storage, Anthropic's record of your Google Cloud Storage bucket in Enterprise Frontier Safeguards (beta). Fix what the failed checks describe, then send the activate request again. If the fix involved applying the Terraform setup file again, wait 10 minutes before resending. One exception changes the target: when a failed check's `message` says to create new External Storage, activate the new record and not the old one.